**Sign-off procedure: confirming that an `anthropic` Python SDK 0.x to 1.x upgrade is finished**

Run this pass after the edits are made and before merging.

1. **Repeat the original searches.** The upgrade began with literal searches (`rg -n -F`) whose hit list became the checklist. Running them again is the verification. Leave out virtualenvs, `.git`, build output and vendored code, as in the first run.

2. **Look for a surviving Python 3.9 floor.** SDK 1.x requires Python 3.10 or newer. Search manifests, CI config, `tox.ini`, `noxfile.py`, `.python-version` and each `Dockerfile`:

   ```bash
   rg -n -F --hidden -g '!.git' -g '!.venv' -e requires-python \
     -e python_requires -e python-version -e py39 -e 3.9
   ```

   Raising the floor is the project owner's decision, so it should be proposed as a separate change and called out. On 3.9, `pip` keeps resolving the last 0.x release.

3. **Compare manifests with lockfiles.** Every `anthropic` entry should reflect 1.x in both places. An `httpx-aiohttp` (or `httpx_aiohttp`) entry also needs a look. If it was pinned only so that `DefaultAioHttpClient()` works, remove it, because the aiohttp transport now ships inside the SDK.

4. **Check raw-response code.** No annotation or import of the SDK's `LegacyAPIResponse` or `_legacy_response` should remain, since 1.x removed the class. Confirm that each `with_raw_response` call site was reviewed.

5. **Validate notebooks.** Edits to `.ipynb` files go into the JSON cell source strings. Confirm that the `%pip install` lines were updated too and that each file still parses:

   ```bash
   python -m json.tool analysis.ipynb > /dev/null
   ```